**Optional plugins reappearing after a move between organizations**

A user whose computer changed organizations could see previously enabled optional plugins reinstalled with no prompt. The condition was that each plugin came from an optional `allowedPluginMarketplaces` entry (GitHub, git, or a URL on any host) whose source matched in both organizations, rather than only from the gateway or bootstrap origin as before. Even machines that had moved earlier got the reinstall the first time they launched the new version. The setting responsible was `claudeAiImport.automatic3pImport`, as changed for third-party (3P) deployments in Claude Desktop v2.42304.0 on 2026-10-15.